# Flashcards: when server-side fallback does less than expected

These cards cover server-side fallback, in beta (`server-side-fallback-2026-07-01`) on the Claude API and Claude Models on Google Cloud (Anthropic managed). The feature retries a refused request on a model chosen through `fallbacks`.

**Front:** Does `fallbacks` promise a second attempt?
**Back:** No. The refusal stands, and no later entry runs, if its category is excluded, if default routing lacks a model for the category, if a stream has a tool-use block open, or if a compaction summary was declined. A message thread adds the chance that the API skips a fallback model.

**Front:** The workspace caps the fallback model at a rate limit of 0. What comes back?
**Back:** The previous model's refusal, with `stop_details.recommended_model` equal to `null`. Later entries aren't tried.

**Front:** Which cause puts a model name in `stop_details.recommended_model`?
**Back:** A fallback model that's rate limited or overloaded. The field names that model. The causes on the two cards above give `null`, apart from the thread case, which isn't one of the field's listed causes.

**Front:** What is sticky routing?
**Back:** Best-effort routing of a conversation's later requests directly to the fallback model that answered.

**Front:** What does the API record for it?
**Back:** The model's ID and a hash of the conversation's start. The content itself isn't kept.

**Front:** Which requests go without it?
**Back:** Those under zero data retention (ZDR) and those with customer-managed encryption keys, because nothing is recorded for them. Requests that continue a message thread neither start it nor use it.